A reconciliation check at a ferry operator fails: its approvals tool logged nine yes-clicks on employees' asks for more Claude budget, yet eleven asks show as granted. The developer suspects lost log lines, but the status itself can explain the gap. In the Spend Limits API for Claude Enterprise, a spend limit increase request with status `approved` was resolved with approval in one of three ways. An admin approved it explicitly, another admin action raised the member's spend limit, or Anthropic support raised a spend limit on the organization's behalf. The number of `approved` requests therefore need not match the tool's calls to `POST /v1/organizations/spend_limit_increase_requests/{id}/approve`, and the check should allow for that difference. The other terminal status is narrower: `denied` means that an admin declined the request.